`server_tool_use` is one of the fields of the `MessageDeltaUsage` object in the Claude Messages API, sitting beside cumulative token counts such as `input_tokens` and `output_tokens`. It reports the number of server tool requests. Its value is a `ServerToolUsage` object, and the field can also be null.

```
server_tool_use: ServerToolUsage or null
```